**Telling a manual skill toggle from an automatic one**

To learn whether a member switched a skill on personally, check the activity type returned by `GET /v1/compliance/activities` in Anthropic's Compliance API. A user turning a skill on or off for their account yields `claude_skill_enabled` or `claude_skill_disabled` (the `claude_plugin_*` equivalents if the skill works as a plugin). When the skill came on without the member acting, for instance because a colleague shared an eligible skill, the record is `claude_skill_auto_enabled`, with the cause in `trigger`. If that skill is then switched off automatically, look for `claude_skill_auto_disabled` and read `reason`.